`group_skill_shares_revoked` is an activity type in the Claude Compliance API feed (`GET /v1/compliance/activities`). It records that an RBAC (role-based access control) group's skill shares in one organization were revoked in bulk, with the group's tagged ID in `group_id`. Although the name mentions only skills, `revoked_count` covers distinct skills and plugins together. Its value is the combined size of the `skill_ids` and `plugin_ids` arrays, the optional fields that hold the tagged IDs of the affected skills and plugins.